**We push our gateway key to laptops through managed configuration. How does Claude Desktop on third-party (3P) pick it up, and where does it keep it while running?**

Claude Desktop on 3P handles credentials according to how they're delivered. A credential that arrives through managed configuration, such as `inferenceGatewayApiKey` or `inferenceBedrockBearerToken`, is read from the OS preference store or registry when the app launches. The app then holds the value in memory.

This path differs from the one for an API key that a user saves in the in-app configuration window. Such a key is stored in the `configLibrary/` files, and Claude Desktop 4.4212.0 or later encrypts it with the operating system's secure storage where the app can use that storage.